Users who join your product by clicking **Continue with Claude** while adding your connector need a way to log in later, and your login page's Claude sign-in button provides it. If the button was limited to test users during testing, show it to all visitors before asking Anthropic to review the connector for sign-up from your connector, which is in beta.